# Decision guide: can you rely on an Agent SDK result that depends on an MCP server?

An agent built with the Claude Agent SDK reports a `status` for each MCP (Model Context Protocol) server in its system init message. Taking the remote GitHub MCP server, authenticated with a personal access token, as the example, the status tells you how to treat the agent's answer.

| Status | What it tells you | What to do |
|---|---|---|
| `connected` | The GitHub token works. | Proceed. |
| `pending` | This can appear in place of `connected` when Claude Code has a cached tool list for the server. | Do not read it as confirmation of the token. |
| `needs-auth` | The server is unavailable to the run. | Investigate before trusting the result. |
| `failed` | The server is unavailable to the run. | Read the error before trusting the result. |

The caution for the last two rows has a specific cause. With the server out of reach, Claude can turn to its built-in tools, so the run may return an answer that never went through the MCP server.

For `failed`, the `error` in the server's `McpServerStatus` entry narrows down the cause. Two openings, `Couldn't read the stored credentials` and `A request to MCP server`, indicate that Claude Code's credential store could not be read.

The Claude Code version affects which row you land in. On versions earlier than v2.1.307, a Mac whose login keychain was locked showed the server as `needs-auth`, not `failed`.